A logistics company ships an internal route-planning plugin from its build pipeline. One morning the upload is refused, and the only change is a debug log that someone committed by accident: thousands of nearly identical lines.

The Plugins API, available to Claude Enterprise organizations, refuses such uploads while content scanning is on. The scan rejects a version whose files together unpack to more than 50 times the size of the archive that Anthropic stores for it. Anthropic can change that limit. The response is a `400`, and its `message` says that the files are too repetitive.

The content of the files causes the refusal, so the fix is in the plugin. Find the repetitive file, which is often a log or a data file, and remove or shorten it. For the logistics team, that means deleting the debug log from the package and uploading again.